**Code review: Claude Code configuration change adding a Stop hook and a skill**

*Comment 1, on the hook's `command`.* The change adds an `asyncRewake` hook in shell form for the `Stop` event:

```json
"command": "python3 ${CLAUDE_PLUGIN_ROOT}/hooks/check.py"
```

Here the interpreter `python3` is followed by a path placeholder with no quotes around it. On any machine where that placeholder resolves to a path containing a space, the script won't run. Claude Code reports it in the conversation view with a notification that begins with the hook's event name and names the script:

```text
Stop hook needs quotes around a path with a space (check.py)
```

Please put the path in double quotes, escaped because this is a JSON file:

```json
"command": "python3 \"${CLAUDE_PLUGIN_ROOT}/hooks/check.py\""
```

*Comment 2, on the folder `.claude/skills/anthropic-skills`.* Claude Code keeps the name `anthropic-skills`, and every name beginning with `anthropic-skills:`, for skills synced from claude.ai. An item with such a name isn't loaded, whether it is a skill folder, a frontmatter `name`, a file or subfolder in `.claude/commands/`, or a saved workflow. If this worked when you tried it, check your version, because releases before v2.1.282 did load skills and commands with these names.

From v2.1.282 on, teammates will get this startup notice:

```text
Not loaded: rename .claude/skills/anthropic-skills, then restart — its name uses "anthropic-skills", a name reserved for the skills synced from your claude.ai account
```

Rename the folder and restart the session. The notice spells out only the first refused item and counts any others with a suffix such as `· 2 more`, so look in the debug log, which names each one, to confirm that nothing else in this change uses the name.